# Exercise: find the misplaced fields in a federation profile

The draft below is meant to be a Workload Identity Federation profile, the config file at `<config_dir>/configs/<profile>.json` that the Claude SDK and the `ant` CLI read. Decide what is wrong before reading the answers.

```json
{
  "authentication": {
    "type": "oidc_federation",
    "federation_rule_id": "fdrl_...",
    "service_account_id": "svac_...",
    "workspace_id": "wrkspc_..."
  },
  "organization_id": "00000000-0000-0000-0000-000000000000",
  "access_token": "sk-ant-oat01-...",
  "base_url": "https://api.anthropic.com"
}
```

**Error 1: `workspace_id` is nested.** It belongs at the top level with `version`, `organization_id`, and `base_url`. The `authentication` object holds `type`, `federation_rule_id`, `service_account_id`, and `identity_token`.

**Error 2: `access_token` is in the config file.** The cached token lives in the secret file `<config_dir>/credentials/<profile>.json`, alongside `expires_at` and, for interactive sign-in, `refresh_token`. The config file is the non-secret half.

**Not an error: `version` is missing.** The field is a `major.minor` string such as `"1.0"`, and the SDK writes it automatically in both files. A hand-written config without it is treated as the current version.

**Not an error: `identity_token` is missing.** The SDK then takes the JWT from `ANTHROPIC_IDENTITY_TOKEN_FILE` or `ANTHROPIC_IDENTITY_TOKEN`.

A corrected file with both optional pieces spelled out:

```json
{
  "version": "1.0",
  "authentication": {
    "type": "oidc_federation",
    "federation_rule_id": "fdrl_...",
    "service_account_id": "svac_...",
    "identity_token": {
      "source": "file",
      "path": "/var/run/secrets/anthropic.com/token"
    }
  },
  "organization_id": "00000000-0000-0000-0000-000000000000",
  "workspace_id": "wrkspc_...",
  "base_url": "https://api.anthropic.com"
}
```